**Q: I keep seeing "TARA" mentioned alongside Claude Code. What is it, and who made it?**

TARA is an AI road appraisal tool that a transport engineer in Kampala built with Claude Code. Its job is economic appraisal of roads, and it works from dashcam footage. The project was the subject of a Code with Claude session whose page address on claude.com gives the title as "How I used Claude Code to build an AI road appraisal tool." The session description introduces the builder as a transport engineer in Kampala and says that TARA was a solo project made for a hackathon.